**Q: My understanding is that the news portion of the S&P Global plugin's sales tear sheet opens with the latest earnings report. Is that correct?**

Yes. In the Sales/BD template of the S&P Global tear-sheet skill, Recent News & Developments leads with the latest earnings report. The template treats that report as the most important recent event for a sales meeting and as the context for everything else. After it come M&A, product launches, leadership changes and major wins. The whole section runs to 3-5 bullets, each a single sentence, ordered with the most recent first, and a bullet includes its date if one is available.